The Microsoft 365 connector, which gives Claude access to Outlook, Teams, SharePoint and OneDrive, is where a financial firm's connector set usually starts, according to Anthropic's Claude adoption roadmap in "Claude for the financial industry." Firms typically add one or two market data, research or document providers that the pilot team uses, such as FactSet, S&P Capital IQ, Morningstar, Moody's, Chronograph or Egnyte. These can be installed a la carte as MCP connectors or accessed inside one of Anthropic's finance plugins, where each still needs to be set up individually.